Setting or clearing an organization's default for a Claude artifact type involves two artifacts. One is the published artifact that defines the template whose default changed, such as the design-system template. The other is the artifact that became the default or, in the case of clearing, the artifact that held that position until then. In the Compliance API feed at `GET /v1/compliance/activities`, the `claude_artifact_type_default_updated` activity identifies the first as `type_claude_artifact_id` and the second as `claude_artifact_id`.